Inclusion proofs and consistency proofs are the two proofs supported by the Access Transparency transparency log, a beta feature of Anthropic's Compliance API. Both work against checkpoints, the signed statements that commit to the log's entries. An inclusion proof shows that a specific event is present at its position under a checkpoint. A consistency proof shows that a later checkpoint is an append-only extension of an earlier saved one, so nothing between them was removed or changed.